A product manager at a real-estate listings firm asks for a side panel that prints the agent's reasoning during long pauses. The developer, Priya, spots an event in the live feed that looks promising, yet she finds no text inside it.

That event is `agent.thinking`, from the beta Stream Events endpoint for Managed Agents sessions in the Claude API. It indicates that the agent is making forward progress via extended thinking. It is a progress signal and not a content carrier, and it has only three fields:

- `type`, which is `"agent.thinking"`
- `id`, the unique identifier of the event
- `processed_at`, a date-time timestamp for when the thinking was produced

The event cannot fill a reasoning panel. Priya can use it for a "still working" indicator instead, with `processed_at` showing when progress was last reported.